**Quick one before I plan this sprint. Our org stores its data outside the US, and I'd like to grant a new team's GitHub repos to Claude in Slack through a Claude Tag Bundle. Any blockers?**

There is one. Organizations that store data outside the US are among the organizations with restricted changes, and those can't add repositories to a Bundle. A Bundle is what gives Claude access to GitHub repositories wherever you attach it in Slack, so the grant you're planning counts as an add.

The restriction also catches a less obvious edit. To drop one repository covered by an `owner/*` entry such as `acme-labs/*`, you replace that entry with the repositories to keep. That replacement counts as adding them, so a restricted organization can't do it. The Claude Tag API is in beta and limited to Claude Enterprise organizations.